**The `aud` claim for a Claude Tag authorization server**

`aud`, the audience claim in the identity token that Claude Tag's federated agent access sends to an authorization server, is an array with one element. That element is the server's issuer identifier, exactly as you entered it when connecting the server. If you left the issuer identifier empty, it is the token endpoint URL, exactly as registered. To see the value, open the **Connect an authorization server** dialog and read its **Audience** row.